A founder of a fast-growing scheduling startup has two needs as he brings Claude into the company. He wants help building his product from start to finish, and he wants AI that fits the way his staff already work.

Two Select partners in the Claude Service partners directory describe work of these kinds. 3Pillar Global provides technology consulting and full-lifecycle software development for high-growth companies, delivering intelligent software, data and AI, and cloud solutions. A.Team says it "builds intelligence systems that embed into your existing workflows, learn from your decisions, and get smarter with every business cycle."

The first description matches his product-building need and names his type of company. The second matches his wish to keep current workflows, and it is A.Team's own claim. Both entries appear under "Select partners" at claude.com/marketplace/service-partners.